An identifier in a Claude Office add-in `access_policies` resource describes which documents match. It has a type (`mip_label_guid`, `mip_label_name` or `file_path`) and exactly one operator from `equals`, `startsWith`, `endsWith` and `exists`. The `exists` operator takes a boolean: `false` means unlabeled and `true` means any label. `mip_label_guid` accepts only `equals`, compared case-insensitively, and `exists`. `file_path` accepts only `equals` and `startsWith`. `endsWith` is available for `mip_label_name` alone.

```json
{ "type": "mip_label_guid", "equals": "<guid>" }
```